# Postmortem: a speed toggle that defeated the prompt cache

**Context.** A team ran a multi-turn research agent on Claude Opus 5.5 through the Claude API, with prompt caching turned on so that repeated context was billed at the cache-read price. Users complained about waiting, so an engineer added a rule: begin each conversation at standard speed and, once it grows long, turn on fast mode with this setting.

```
speed: "fast"
```

**What happened.** At the turn where the rule fired, the request missed the prompt cache.

**Cause.** Changing `speed` in the middle of a conversation misses the cache. The rule also raised the token rate, because fast mode, offered on Claude Fable 5.2 and Claude Opus 5.5, charges twice the standard token prices in return for up to 2.5x higher output tokens per second.

**Corrective actions.**

1. Choose `speed` when a conversation opens and hold it constant until the conversation ends.
2. Trial the other way of speeding up an agent, which lowers cost instead of raising it: state that time matters, and show the elapsed time on every request. The statement can go in the first `user` message or in the system prompt.
3. Gate that trial on the team's own score. The technique can give up a few points of quality. In Anthropic's tests, the average score of a single Claude Opus 5.5 agent at `medium` effort dropped 4.1 points on DRACO research tasks, and the score on an internal physics set dropped 3.0 points.

**Open question.** The team has to decide which price it prefers to pay for shorter waits: doubled token prices with fast mode, or a possible loss of score with the elapsed-time clock.